**Looking up, measuring and ranking: three TrueGradient forecast skills compared**

The Claude plugin marketplace lists TrueGradient Planning Analysis as a set of five skills that, by the listing's description, make Claude answer demand, supply and inventory questions using only final, approved TrueGradient data. Three of its forecast skills do different jobs with that data.

| Skill | Action | What it works with |
|---|---|---|
| truegradient-forecast-lookup | Looks up values | Final forecast, actual sales, forecast uncertainty interval |
| truegradient-forecast-accuracy | Measures past months | Accuracy, bias, error trend |
| truegradient-forecast-risk | Ranks by forecast risk | Stored accuracy, bias, volume-contribution and trust_zone data |

Lookup addresses one chosen subject, which may be a product, SKU, variant, category, brand, channel, customer, region or time period. The risk skill orders many subjects against each other, showing which products, SKUs, variants, categories, brands, channels or regions carry the most forecast risk in TrueGradient.

Accuracy and bias figure in two of these skills. The accuracy skill measures them over past months, and it can show whether the forecast systematically runs too high (over-forecasting) or too low (under-forecasting). It computes accuracy percentages as 1 − WMAPE, so a lower WMAPE error value gives a higher accuracy. The risk skill treats stored accuracy and bias as two of four inputs, combining them with volume contribution and trust_zone to produce its ranking.